**Timeline: dates behind the AI work of Pacific Community Ventures**

Pacific Community Ventures (PCV) is a community development financial institution (CDFI). These dates come from a June 2026 conversation between Anthropic, PCV Chief Data Officer Sachi Shenoy and PCV CEO and President Bulbul Gupta.

**1925.** This is the starting point of a scenario from the organization Sheconomy. Its founder, Janine, wanted to model today's world had women then earned as much as men and been as represented in the economy and politics. PCV used Claude to help tie historical economics research into the data-backed headlines of Sheconomy's national campaign.

**About 35 years before 2026.** CDFIs were intentionally created as an industry, Gupta said, for low- and moderate-income entrepreneurs and communities that banks excluded or did not write small enough checks for. She cited this purpose as the reason PCV trains on its own inclusive lending data and does not adopt traditional finance's models.

**2017.** By Gupta's account, women owned 51% of U.S. assets for the first time. She said they control more and more as $53 trillion passes from boomers to Gen X and millennials.

**June 2026.** PCV launched its data commons, inviting CDFIs nationwide to contribute de-identified historical lending data. PCV's uses of Claude at the time ranged from a voice survey tool for candid worker feedback to an underwriting co-pilot in early development.

**Still ahead as of June 2026.** PCV planned to train a much larger predictive model on the commons data. Shenoy hoped to build an internal knowledge base with Claude so staff could look up historical data points or report statistics themselves. Gupta's larger goal was a national financial model for underserved entrepreneurs and communities, built from CDFI data.